**Six tool names and the connector they belong to**

Six tools come with one of the connectors in the Claude marketplace on claude.com. Three are checkers: `link-checker`, `phone-number-checker` and `digital-footprint-checker`. One, `password-generator`, is named for passwords. The remaining pair, `list-products` and `get-product-details`, have products in their names. The full set belongs to the Bitdefender connector for Claude, whose listing calls it a collection of free tools that help users avoid malware, phishing attempts and counterfeit websites.